**Our theory of the case has shifted since we opened the matter in the Litigation Counsel Plugin. Can I just type the new thinking into `matter.md`, or does a command own that file?**

You can type it in. The Litigation Counsel Plugin (`litigation-legal` in anthropics/claude-for-legal) allows direct edits to a matter's `matter.md` for evolving theory and posture notes. That file sits in the matter's folder and holds the narrative intake, theory and posture. Two commands also touch it: `/matter-intake` writes it at intake, and `/matter-close` appends to it. The neighboring `history.md` follows a stricter convention, being append-only in practice.